The on-call developer for a hotel booking chatbot on Azure Kubernetes Service (AKS) has a pod that obtains its Microsoft Entra token without trouble, yet the Claude API refuses to trade it for an access token. She wants a short list of suspects.

This trade is Workload Identity Federation, where a federation issuer record says whose tokens Anthropic accepts and a federation rule matches their claims. On AKS, four Azure-side causes are the most common:

- **Issuer mismatch:** the registered `issuer_url` differs from the token's `iss`.
- **Token lifetime:** the token lives longer than the issuer's `max_jwt_lifetime_seconds`.
- **Audience mismatch:** the rule's `audience` differs from the token's `aud`.
- **Claim name mismatch:** the rule matches on a claim that the token does not carry, and such a rule never passes.

Decoding the Entra token lets her check each one.